**To call a tunneled server from the Messages API, do I send the `mcp-tunnels-2026-06-22` beta header and some special tunnel fields?**

Neither is part of that call. `mcp-tunnels-2026-06-22` is the separate beta used by the Tunnels API. With MCP tunnels on Claude Platform (research preview), a Messages API request treats your private Model Context Protocol (MCP) server like any other remote one: put its URL in the `mcp_servers` array. The request body and the `anthropic-beta` header use the standard format of the MCP connector, the Messages API feature for calling remote MCP servers, with a beta such as `mcp-client-2025-11-20`. Only the `url` value is specific to the tunnel.